# Exercises: predict the outcome of a message thread request

Message threads (beta) let the Claude Messages API remember a conversation briefly. A *create* request starts a thread with the full conversation, a *continue* request adds new messages, and a *replay* is a fresh create request sent after a continue request fails with a 404 `thread_not_found`.

**Exercise 1.** A JSON serializer writes empty fields as `null` and produces this fragment. What happens?

```json
{
  "thread": {"type": "continue", "previous_message_id": "<previous response id>"},
  "tools": null
}
```

*Answer.* The API returns a 400. On a continue request, `system` and `tools` must be missing altogether. They reappear only in a create request, which includes a replay.

**Exercise 2.** Claude's last response contained a `tool_use` block. The client sends that response followed by the tool's output. What happens?

*Answer.* An error comes back, since the thread already has that response. The correct request begins with a `user` message that holds the `tool_result` blocks.

**Exercise 3.** On Claude Platform on AWS, one job creates a thread under one IAM role, and a second job continues it seconds later under another role. What is the risk?

*Answer.* The continue request can fail with `thread_not_found`. A request from a different organization, workspace, user or service account than the creator's is one cause of that error. Keep the same API key and workspace for the life of a thread, and on AWS the same IAM role or user.

**Exercise 4.** A very large conversation is replayed successfully, and the next continue request returns `thread_not_found` again. Should the client replay once more?

*Answer.* It should drop the `thread` field and send the conversation without it. A repeat failure straight after a replay suggests that the API cannot store this conversation.